**Q: New to the Anthropic Python SDK here. In the Cookbook's Text to SQL example, the client is created with empty parentheses. Did they forget the key? And which model is it using?**

Nothing was forgotten. The Claude Cookbook guide "Text to SQL with Claude" (published September 23, 2024) first puts the Claude API key in the `ANTHROPIC_API_KEY` environment variable, and only afterward creates the Python client, with no key argument:

```python
import os
from anthropic import Anthropic

os.environ["ANTHROPIC_API_KEY"] = "YOUR_ANTHROPIC_API_KEY"

client = Anthropic()
MODEL_NAME = "claude-sonnet-5-5"
```

Keep that order: set the variable, then call `Anthropic()`, and swap the placeholder for your own key. The model is `claude-sonnet-5-5`, stored in the `MODEL_NAME` constant during setup.